**Q: I started a Code session in Claude Desktop on third-party (3P) without picking a folder, then deleted it. Why are its files still around?**

Such sessions get a private working folder under `scratch-workspaces/` in the application-data directory. When you delete the session yourself, the app deletes that folder and its files about a week later. Automatic deletion of idle sessions removes the folder when it deletes the session.

Two exceptions apply. A folder that another session still uses stays. A folder that a scheduled task runs in also stays, unless automatic deletion deletes the session. Where `codeSessionRetentionDays` is set, that folder stays only while the task's creation or last run falls within that period.